**Working example of company-account sign-in to an LLM gateway in Claude Code?**

Put two things in `managed-settings.json`: the gateway's address in `ANTHROPIC_BASE_URL` under `env`, and the `inferenceIdpOidc` object that describes your identity provider.

```json
{
  "env": {
    "ANTHROPIC_BASE_URL": "https://llm-gateway.example.com"
  },
  "inferenceIdpOidc": {
    "clientId": "YOUR_CLIENT_ID",
    "issuer": "https://login.microsoftonline.com/YOUR_TENANT_ID/v2.0"
  }
}
```

The gateway address must begin with `https`. Swap in your own gateway URL, the client ID your identity provider issued, and its issuer URL. With this deployed on the machine, developers sign in to the gateway using their company accounts. The `inferenceIdpOidc` key needs Claude Code v2.1.347 or later.